**Requesting zero data retention (ZDR)**

Zero data retention (ZDR) is requested through a contact that depends on the platform in use. Customers of the Claude API contact the Anthropic sales team at `https://claude.com/contact-sales`. Customers of Claude Platform on AWS and of Claude Models on Google Cloud (Anthropic managed) contact their Anthropic account representative. ZDR in this context means Anthropic's Legacy ZDR arrangement.